**Q: I've built several sites on Agility CMS. Am I right that Claude's Agility CMS plugin goes past basic content fetching and also deals with caching when editors publish?**

That's correct. The relevant skill in the Agility CMS plugin is `build-frontend`, and caching and revalidation on publish are part of what it covers.

The skill builds or fixes a website front end, meaning the site code that reads content from Agility CMS and displays it. Besides caching and revalidation, it covers fetching content and pages and rendering components, linked lists, images and rich text. Because fixing is in scope along with building, it applies to a front end you already have as well as to a new one.